**The token counting endpoint leaves resumption tokens intact**

The Claude API's token counting endpoint takes the `resumption` field from the Resumable Messages beta (header `resumption-2026-10-08`). Its count covers the incomplete block, meaning the block that was unfinished when the turn paused. The resumption token isn't consumed by the call, so the same token can still be used afterward to resume the turn.

```json
"resumption": { "type": "enabled", "token": "Er0BCkYIBxgC..." }
```